**Q: How can I predict which of a member's OAuth tokens will stop working when I sign them out with the Claude Enterprise Admin API?**

Ask whom each token was issued for. The beta endpoint `POST /v1/organizations/users/{user_id}/sign_out` treats three kinds differently:

| Issued for | Result |
| --- | --- |
| The organization whose key sends the request | The token ends. |
| Another organization | It keeps working until you send the request there, with that organization's key. |
| The person's account, not an organization | It keeps working, and this request can't end it. |

Repeating the call elsewhere needs no new lookup, since the person's `id` is the same in every organization. You do need a separate `write:members` key for each one, because such a key works only in the organization where it was created.